**Admin API support for removing Console organization admins**

Member management in the Admin API extends to admins when the organization is a Claude Console organization: a member who holds the `admin` role can be removed by an API request, provided the request uses the right credential. There is an exception. In a few organizations, the removal request returns a 400 error regardless of which credential is sent. Claude Enterprise organizations are different, as their admins can't be removed through the API.